# Troubleshooting: a telemetry destination stopped getting one workspace's spans

**Symptom.** A telemetry destination, which is an endpoint registered for a Claude Platform organization to receive telemetry, no longer gets trace spans from one workspace.

**Where to look.** Query the Compliance API's activity feed, `GET /v1/compliance/activities`, for changes to the destination's workspace list:

```http
GET /v1/compliance/activities?activity_types[]=platform_telemetry_destination_workspace_removed
```

Run the same query for `platform_telemetry_destination_workspace_added`. Both activity types carry a `telemetry_destination_id` string and a `workspace_id` string, the tagged ID (such as "wrkspc_01HX...") of the workspace put on or taken off the list. Match both values to your case, and keep paging until `has_more` is `false`.

**Cause 1: the workspace was removed from an "include" list.** Such a list names the workspaces that are covered, so taking one off ends delivery of its spans.

**Cause 2: the workspace was added to an "exclude" list.** An addition can cut off data. An "exclude" destination stops receiving spans from a workspace that joins its list, whereas the same activity on an "include" list starts delivery.

**Cause 3: the destination was deleted.** Deletion also produces removal activities. Leaving an "exclude" list normally brings a workspace's spans back, but that does not happen when the destination was deleted.

**Cause 4: the workspaces type changed.** Check `platform_telemetry_destination_updated` activities. A switch among "all", "include" and "exclude" shows up as a `workspaces` entry in `updates`. It comes last, after any `endpoint_url`, `traces_endpoint_url` and `traces_content_mode` entries, which appear in that sequence. An empty `updates` array means that the endpoint URL, traces URL, content mode and workspaces type were all left unchanged.